**General rules and repository rules in anthropic-sdk-java's REVIEW.md, compared**

REVIEW.md in the Anthropic SDK for Java repository (anthropics/anthropic-sdk-java) states what code reviewers report as Important, beyond functional bugs, and what they should not report. Its rules sit in two places, which are changed in different ways.

| | General rules | "This repository's own rules" |
|---|---|---|
| Origin | Written by a generator | The one section the generator does not write |
| How to change | Change the generator | Add rules for hand-written code in this section |
| Lists | Important findings, and things not to report | The same two lists |

Both parts address hand-written code that works alongside generated code. Among the general rules, a hand-written list of fields, variants or names is Important when generated code also carries that list, a missed member would cause a bug, and no tripwire test (a test that catches the miss) exists. Another general rule flags code that fails on an enum member, union variant or field that this version of the SDK does not know.

The repository's own rules name specific types and files. Reading a field by name out of a `JsonValue`, whether through `_json()`, `asObject()` or `JsonValue.from(model)`, is Important when a generated accessor returns that field. So is a new entry in `config/detekt/baseline-*.xml` for code that the diff adds. A further rule covers public functions that derive a JSON schema from a `Class`: such a function is reported if it lacks a `JsonSchemaLocalValidation` parameter, if that parameter is not last, or if its default is not `JsonSchemaLocalValidation.YES`.